**I'm writing a small service that starts sessions against our own Managed Agents server, and I code with Claude as an assistant. What context should I hand it first?**

Give Claude the `operator-guide.md` file from the release archive of self-hosted Claude Managed Agents, and have it read that file before you start. Each release's archive includes this operator guide, written for that version, so use the one that came with the release your server runs. Once Claude has read it, Claude can help you write code that connects to the server. The same file covers the operations side too: it lets Claude help you configure and run the server. Your service itself reaches the server with the SDK or the `ant` CLI.